Custom data retention controls, network-level access control and IP allowlisting go beyond what Anthropic's Team plan lists, and so do audit logs, SCIM and the Compliance API. Group spend limits and role-based permissions belong in the same set, along with managed vulnerability scanning through Claude Security, which is in beta. An organization gets these on the Claude Enterprise plan, which carries all Team plan features, Claude Code among them, in addition.